Three test outputs came back for a translator's new skill, and he wrote a complaint under only one of them. He left another box blank because the result looked right, and now he wonders whether the blank will be read as a skipped review.

It won't be. The skill-creator skill from Anthropic's claude-plugins-official repository tells Claude that an empty `feedback` string in `feedback.json`, the file that stores the user's review comments, means the user thought that output was fine. An entry like this one counts as approval:

```json
{"run_id": "eval-1-with_skill", "feedback": "", "timestamp": "..."}
```

Claude is instructed to put its improvement effort into the test cases where the user raised specific complaints. For the translator, the next revision concentrates on the single run he objected to, and he doesn't need to type "looks good" under the others.